**Skipping the wait when contacting Anthropic sales**

Customers who would rather not wait have a chat route available at claude.com/contact-sales. According to Anthropic's wording there, this route lets them get started in minutes. The conversation is held with what the Contact sales page calls a buying agent, and the page presents it as a way to skip the wait, inviting visitors in with the words "Chat now."